**I'm new to this. My containers started, and I used the little hello sample server. How do I check that the whole tunnel works, and what address do I use?**

Test it from the far end: an MCP tunnel deployment on Claude Platform (research preview) is verified end to end by calling one of your upstream MCP servers, the servers listed under the proxy's `routes`, from Anthropic's side. You can attach the server to a Managed Agent or the Messages API. The Docker Compose sample setup maps the `echo` subdomain to the sample server:

```yaml
routes:
  echo: http://hello-mcp:9000
```

With that route, the URL to call is `https://echo.<your-tunnel-domain>/mcp`. Replace the placeholder with your tunnel's domain, which has the form `abcd1234.tunnel.anthropic.com`.